Someone who wants to identify talent, find qualified leads, write personalized outreach or research a prospect can do that work inside a Claude chat, according to one plugin's marketplace listing. The listing describes these four tasks as happening "all directly within your chat." The plugin in question is Vibe Prospecting, which brings business-to-business data into Claude.